**Q: If the platform data has gaps, can the alts brief fill them in from last quarter's brief or from what Claude already knows about a fund manager?**

No. The `/alts-brief` skill in Anthropic's Claude for Financial Advisors plugin, which prepares a meeting-ready brief on a client's alternative investments, restricts where its content can originate. Every commitment, net asset value (NAV), capital call, distribution, fund name and metric must come from one of three places: a read of an alts platform (iCapital, Addepar or CAIS), a fund document, or the advisor. The skill instructs Claude never to take these from a guess, from a prior brief, or from knowledge of the manager. An earlier brief therefore does not count as a valid origin for a figure, even if it covered the same client and the same fund.